**MCP Apps SDK (`@modelcontextprotocol/ext-apps`)**

The MCP Apps SDK is the library for building MCP Apps, the interactive UI that an MCP server renders inside a Claude conversation. Its GitHub repository is `modelcontextprotocol/ext-apps`, and its npm package is `@modelcontextprotocol/ext-apps`. The SDK has two halves. The first is a set of server helpers that attach UI metadata to tools and resources. The second is a small browser client that the UI itself loads in order to talk to the host. A single package provides both.